**Q: Am I right that the initiating-coverage skill treats a peer comparison table without summary statistics as an error?**

Yes. For Table 5, Comparable Companies, Task 5 (Report Assembly) of the initiating-coverage skill in Anthropic's anthropics/financial-services repository tells Claude to read the `Comparable Companies` tab, which Task 3 (the valuation analysis) adds to the financial model workbook. Claude extracts the full table with company names as row headers. A check marked CRITICAL follows: verify that statistical summary rows are present at the bottom for Maximum, 75th Percentile, Median, 25th Percentile and Minimum. The instruction for a failed check is, "If statistical summary is missing, report ERROR".